**After Claude asks for a tool, what do I send back?**

*Got `stop_reason: "tool_use"` from the Claude Messages API. Next step? Python.*

Run the requested tools, append Claude's content as an assistant message, append your results as a user message, and call the API again. Repeat until the stop reason is something else, then treat that response as final. Here `execute_tools` stands for your own function that runs the tools:

```python
def run_with_tools(client, user_query, tools):
    messages = [{"role": "user", "content": user_query}]
    while True:
        response = client.messages.create(
            model="claude-opus-5-6",
            max_tokens=1024,
            messages=messages,
            tools=tools,
        )
        if response.stop_reason == "tool_use":
            tool_results = execute_tools(response.content)
            messages.append({"role": "assistant", "content": response.content})
            messages.append({"role": "user", "content": tool_results})
        else:
            return response
```

This loop does not support async tools, because it can return while such a call is still running. Requests that enable Resumable Messages (beta) follow that feature's own steps for `tool_use`.